# Decision guide: Messages API or Message Batches API?

The Messages API answers a request immediately. The Message Batches API accepts many Messages requests together and processes them asynchronously. Five questions help settle the choice.

**Can the answer wait?** A batch might need up to 24 hours, although many finish sooner. The size of the batch, current demand and your own request volume determine the actual time, and a batch can expire without completing in those 24 hours. Work that needs an immediate response belongs on the Messages API.

**How much does cost matter?** Batches are priced 50 percent below standard API prices. The discount covers all usage: input tokens, output tokens and any special tokens.

**Does the request rely on an unsupported feature?** Batches accept nearly all Messages API features, most betas included. These are the parameters they do not support:

- `stream`
- `speed`
- `fallbacks`
- `server_timeout_minutes`
- `max_tokens: 0`

Async tools are also missing from batches. A request that depends on any of these can't be batched in that form.

**Is bulk work competing with live traffic?** Using the Batches API leaves your Messages API rate limits unaffected. Batches are still limited, by HTTP request-based rate limits and by limits on how many requests are waiting to be processed.

**Is the response very long?** Extended output, a beta enabled with the `output-300k-2026-03-24` header on a qualifying model such as Claude Opus 5.5, exists only for batches. It is intended for lengthy single-turn work: a book-length draft, technical documentation, an exhaustive data extraction, a large code scaffold or a long reasoning chain. For those jobs it raises the `max_tokens` cap from 128,000 to 300,000.